Priya wrote a simple word-matching search for her hospital cafeteria supplier's order notes. Every word in a question counts equally, so long notes full of "a" and "the" outrank the short note holding the order reference she typed.

BM25, a lexical (exact-term) search algorithm used in retrieval-augmented generation (RAG) pipelines, is built on the insight her search lacks: rare terms matter much more than common words. Anthropic's Claude with Google Cloud's Vertex AI course shows this with the query "a INC-2023-Q4-011". The word "a" has frequency 5 and gets low importance. The ID "INC-2023-Q4-011" has frequency 1 and gets high importance. BM25 counts how often each term appears across all documents, scores less frequent terms higher, and returns chunks with more instances of the higher-weighted terms. A rare order reference would then drive Priya's ranking instead of filler words.